A law student who has already finished setup in Anthropic's law-student plugin may later need to alter a single detail of their study profile. Re-running the whole cold-start interview, the plugin's initial setup conversation, would be excessive, and hand-editing YAML is not required either. The plugin, part of the claude-for-legal GitHub repository, handles this with a guided skill named `customize`, run as `/law-student:customize`. The student can optionally follow the command with a section name or a description of the change they want.